"Prompt tricks" is the phrase that Claude Academy's Teaching AI Fluency course uses for what students are often thinking about when they arrive. The course treats this starting point as insufficient. In its lesson on the Description-Discernment loop, which concerns sustained conversation and shared context with AI, it says students need to develop a more sophisticated understanding of how to build genuine collaborative relationships with AI.